The operations lead at a film-subtitling shop has a certificate for the company's public website and wonders whether it can also cover traffic inside the cluster that will host their caption-fixing agent.

Self-hosted Claude Managed Agents has him create a separate one. The dispatcher, which gives each session a sandbox pod, serves this certificate, and the sandboxes trust it. It uses an EC P-384 key, lasts 825 days, and names the dispatcher's in-cluster addresses. With the `cma` namespace in place, he runs:

```bash
(umask 077 && openssl req -x509 -newkey ec -pkeyopt ec_paramgen_curve:P-384 -pkeyopt ec_param_enc:named_curve -nodes -days 825 \
  -subj "/CN=cma-dispatcher.cma.svc" \
  -addext "subjectAltName=DNS:cma-dispatcher.cma.svc,DNS:cma-dispatcher.cma.svc.cluster.local" \
  -keyout tls.key -out tls.crt)
kubectl -n cma create secret tls cma-dispatcher-tls --cert=tls.crt --key=tls.key --dry-run=client -o yaml | kubectl apply -f - &&
kubectl -n cma create configmap cma-dispatcher-ca --from-file=ca.crt=tls.crt --dry-run=client -o yaml | kubectl apply -f - && rm -f tls.key
```

The certificate ends up in the TLS Secret `cma-dispatcher-tls` and, as `ca.crt`, in the ConfigMap `cma-dispatcher-ca`. The final command removes the local `tls.key`.